**Can Claude actually work with my Gmail and Google Calendar, or is that only for paid business accounts?**

It isn't limited to business accounts. The Google Workspace connectors, which cover Gmail, Google Calendar, and Google Drive, are available for all users on Claude and Claude Desktop. Once they're connected, Claude can search and send email, manage your calendar, work with documents, and save files, and you never have to leave the conversation to do it.

Team and Enterprise plans add one step. An Owner or Primary Owner has to enable these connectors at the organization level first, and individual members can't authenticate with their Google accounts until that's done.